# Practice incident review: requests that skipped EFS without an error

This hypothetical review concerns a platform that serves Claude to its end customers through Amazon Bedrock with Enterprise Frontier Safeguards (EFS). EFS keeps retained prompts and responses in customer-controlled storage. Each EFS end customer has a Bedrock project of their own, linked to a user profile that identifies them to Anthropic.

**What happened.** A Python service began sending traffic for a newly enrolled end customer through the Anthropic SDK's `AnthropicBedrock` client. Calls succeeded, yet they named no project.

**Root cause.** The developer put the project ID in the SDK's workspace ID argument, which doesn't name the project. The SDK's `bedrock-runtime` client calls `InvokeModel`. That API and its streaming version read the project ID from the `X-Amzn-Bedrock-ProjectIdentifier` header and `user_profile_id` from the body.

**Why no alarm fired.** Monitoring watched for 400 errors. A missing or different user profile produces one, but a request with no project can be served without EFS and with no error.

**Fix.** With the latest Anthropic SDK and its Bedrock package installed, the call now names both IDs and goes to the project's Region:

```python
from anthropic import AnthropicBedrock

client = AnthropicBedrock(aws_region="us-east-1")

message = client.messages.create(
    model="us.anthropic.claude-fable-5-2",
    max_tokens=128,
    messages=[{"role": "user", "content": "Hello"}],
    user_profile_id="uprof_011CZkZCu8hGbp5mYRQgUmz9",
    extra_headers={"X-Amzn-Bedrock-ProjectIdentifier": "proj_abc123def456"},
)

print(message.content)
```

**Follow-up items.**

- Refuse, inside the service, to send an EFS end customer's request when the project ID is empty.
- Audit the services written against an AWS SDK, where the project ID is passed as `projectIdentifier`.
- Remove application inference profiles from EFS code paths, because a request that names an end customer's project can't use one.